Seeing several answer attempts in the stream of one Claude Agent SDK query is normal with structured outputs, in TypeScript and Python alike. An attempt whose object fails to match the developer's JSON Schema gets a `tool_result` marked `is_error: true` rather than the usual `Structured output provided successfully`, and the agent then tries once more. Each attempt is a separate call to the `StructuredOutput` tool, which Claude Code adds to the session so the agent can return its answer.